# Team and Enterprise compared: administering the new Claude projects

The new version of Claude projects is in public beta on both Team and Enterprise plans. The plans differ in who controls it and in what happens when nobody acts.

| | Team | Enterprise |
|---|---|---|
| Who can turn it on | Owners and Primary Owners | Owners, Primary Owners, and users whose custom role has Owner access |
| If nobody acts | Starts turning on by default December 9, 2026, in eligible organizations | Stays off during beta |

A Team Owner or Primary Owner who wants Projects to stay off has a deadline: clicking "Keep disabled" before December 9, 2026. An Enterprise organization has to opt in during beta. Enterprise Admins, and custom roles that can manage members, can see the setting without being able to change it.

## What is the same on both plans

**Remote Control starts off.** Claude splits a project's work into threads. Those threads can run on a user's own computer only when Remote Control is on in Organization settings > Claude Code, and it's off by default on Team and Enterprise alike.

**Existing controls carry over.** Spend limits and admin model settings apply to projects.

**Billing follows the place of creation.** Use of a project created from the Chat tab is billed as Cowork, and use of one created from the Code tab is billed as Claude Code. Prices don't change on either plan.